# Handoff note: the Safety Cases sync job you now own

You're inheriting the scheduled job that copies our Safety Cases into a local table. Anthropic sends a Safety Case when it wants us to look into flagged messages, and the team has 7 calendar days to respond, so the job checks often. It uses the Safety Cases API, a beta part of the Compliance API, through the Python SDK:

```python
import os
import anthropic

client = anthropic.Anthropic(api_key=os.environ["ANTHROPIC_ADMIN_KEY"])

cases = client.beta.compliance.review.cases.list(
    updated_at_gte="2026-11-23T18:15:34Z",
    order_by="updated_at",
    order="asc",
    limit=100,
)

for case in cases:
    print(case.id, case.status.type, case.updated_at)
```

We call the Claude API with a Console Admin API key. On Claude Platform on AWS or Claude Models on Google Cloud (Anthropic managed), the credentials and base URL would be different.

Four choices here are deliberate:

1. **The timestamp.** `updated_at_gte` is the Python keyword for `updated_at[gte]`. A first run omits it. Each later run sends the largest `updated_at` read so far.
2. **The field being filtered.** With `updated_at[gte]`, results cover Safety Cases that opened, closed or got a Safety Notice (a message from Anthropic) since that time. Switching to `created_at` would hide later closings and notices on cases we already read, and could skip a new case.
3. **Writes keyed on `id`.** Expect repeats. Cases slightly older than our timestamp come back, and a case reappears when it closes or gets a notice. Update the existing row.
4. **No saved page token.** `limit=100` is the page size, and the `for` loop fetches the remaining pages itself. The underlying `next_page` value belongs to a single list result, and the API answers 400 if the filters or order differ, so it is never carried to the next run.